# Why a cease-and-desist letter gets guardrails

A cease-and-desist letter (C&D) asserts a legal right and demands that someone stop doing something. The cease-desist skill, part of the IP Counsel (`ip-legal`) plugin in Anthropic's GitHub repository anthropics/claude-for-legal, describes it as one of the most consequential letters an intellectual property practice sends or receives.

The skill names risks on both sides. Sending a C&D is a first step toward litigation. The recipient can file a declaratory judgment action in a forum of its own choosing, and assertions that are overbroad or made in bad faith can be used against the sender. Receiving a C&D starts a clock and forces a decision.

Each side has its own mode. `/ip-legal:cease-desist --send` drafts a letter calibrated to the user's enforcement posture, and `/ip-legal:cease-desist --receive` turns an incoming letter into a structured options memo with a recommendation.

For the asserting side, the skill sets out a sequence for Claude to follow: identify the right, the conduct, the relationship and the demand, calibrate to the posture, draft, and run a pre-delivery gate. The skill calls this checkpoint the "loud gate". It runs before any final draft is written to disk, and the instruction is not to skip it.

Geography limits what a letter can assert. According to the skill, trademark rights are territorial, and "a US registration does not travel." Copyright is multilateral under Berne, yet its enforcement is specific to each jurisdiction, and statutory remedies, including US §504 statutory damages, turn on local law.